A mining company's shift-report assistant uses Claude Mythos 5.1 on Amazon Bedrock, and a second team wants Claude Opus 5.6. Both teams would like routine log entries handled lightly and incident analyses handled thoroughly within one chat.

Per-message `effort` (beta), set through a system message's `output_config`, does this, but Bedrock's two routes support different models. Claude in Amazon Bedrock supports it on Claude Opus 5.5, Fable 5.1 and Mythos 5.1, which suits the first team. The Bedrock InvokeModel API supports it on Claude Opus 5.5, Opus 5.6, Sonnet 5.6, Fable 5.1, Fable 5.2 and Mythos 5.2, which suits the second.

For InvokeModel, the beta value goes in the request body's `anthropic_beta` array:

```json
{
  "anthropic_beta": ["mid-conversation-output-config-2026-07-01"]
}
```

Only Claude Opus 5.5 and Fable 5.1 appear on both lists.